**Can our telemetry show when someone imports Claude.ai history into Claude Desktop, or when an SSH host lacks the sandbox we configured?**

Claude Desktop v2.26454.0 (2026-10-06) added an event for each case in third-party deployments.

The `desktop_claude_ai_import` event joined the desktop OpenTelemetry export at log level `info`. It was logged for each Claude.ai history import made by sign-in or from a file. For an import by the built-in Claude.ai sign-in, it also named the organization the history came from.

The second event was sent to your OTLP collector, the service that receives the OpenTelemetry export, when an SSH host wasn't running the sandbox your configuration asks for.